Someone who wants to practice producing work with Claude that is better than what a human or an AI would manage separately can find that exercise on Claude Academy. It involves a real project, not a hypothetical one: the learner tells Claude what is needed, judges the response, and repeats the cycle. The course offering it is "AI Fluency: Framework Foundations," and the relevant lesson covers the Description-Discernment loop, named for the two skills it puts to use.